Getting the SMS sessions of a user and getting those of an account take the same OAuth scope in Zoom Phone. The granular scopes reference in the OAuth skill of the Zoom plugin for Claude draws no distinction between "Get user's SMS sessions" and "Get account's SMS sessions": both are listed with an unsuffixed scope, an `:admin` version and a `:master` version. The name that they share is `phone:read:list_sms_sessions`.